# Worked Example: Good Replay Grades, Unchecked Diagnoses

Consider a hypothetical team running Anthropic's On-Call Kit (`anthropics/oncall-kit`), in which Claude investigates alerts and posts a diagnosis with a link behind every claim. The team's replay evaluation, which grades diagnoses of resolved incidents against what actually happened, comes back with good grades. During one week, Claude posts ten diagnoses. For six of them, an engineer acts with no evidence link clicked, no pushback and no independent check noted in the thread. The kit's rubber-stamp fraction for that week is six out of ten.

**Would the replay score reveal this?** It would not. The kit's `eval/replay.md` says plainly that the evaluation does not measure whether the humans still cross-examine. It calls diagnoses being accepted without pushback "a team-culture regression no replay score will catch."

**Is the behavior surprising?** By the kit's account, no. Acceptance without verification is described as the default human response to a diagnosis that is confident and well formatted. For that reason `eval/replay.md` treats the rubber-stamp fraction as the sole early warning that cross-examination has stopped.

**What enforces safety in each incident?** The kit's CLAUDE.md rules do, not the replay evaluation. The property they enforce consists of evidence links, mitigation decided by a human, and verification against baseline.

**Where should the team look next?** `eval/replay.md` advises watching for the problem in the threads, which is where pushback and independent checks are noted.